A help-desk bot for a bike-rental service has a debug panel that prints the planning model's advice. It worked with Claude Opus 4.8 in that role and went blank after a switch to Claude Opus 5.6.

The bot uses the Claude API's advisor tool (beta `advisor-tool-2026-03-01`), where the request's model consults an advisor model and receives an `advisor_tool_result` block. The panel reads `.text` unconditionally. Claude Opus 5.6 encrypts its advice, so the payload sits under `encrypted_content` and `.text` yields nothing. A developer cannot read encrypted advice and can only replay it, by appending the full `response.content` to `messages` for the next turn. In Python, with `response` from `client.beta.messages.create(...)`:

```python
for block in response.content:
    if block.type == "advisor_tool_result":
        if block.content.type == "advisor_result":
            print(block.content.text)
        elif block.content.type == "advisor_redacted_result":
            print("[encrypted advice]")
messages.append({"role": "assistant", "content": response.content})
```